**Troubleshooting guide for the Sentry autofix quickstart**

Match the symptom to its cause when running the Sentry autofix quickstart (`anthropics/claude-quickstarts`), where Claude Managed Agents sessions fix Sentry issues.

**If the server refuses to start,** look at the default branch. It needs a GitHub branch ruleset with Active enforcement, "Require a pull request before merging", "Block force pushes" and nobody on the bypass list. A classic branch protection rule fails the check, since admins are exempt from it unless "Do not allow bypassing the above settings" is ticked, and the token is usually an admin's. When the GitHub plan lacks rulesets for private repositories, the demo repository can be made public.

**If the browser cannot load `localhost:8976` after `npm run sentry-login`** on a remote machine, copy that final URL into the terminal. The approval screen should have only Inspect Issues & Events and Seer checked. The script then saves an `mcp_oauth` credential to the vault, probes it and prints `credential: validation status`.

**If that status reads `invalid`,** or the first fix ends in `mcp_authentication_failed_error`, or tool results contain 403s, the Sentry organization is turning away the user-bound MCP OAuth token because of SSO enforcement or a similar policy. Do not keep rerunning the login. The org-issued token that would work must be sent as `Authorization: Sentry-Bearer`, and the vault can send only `Bearer`. Read "Known limitations" in the README.

**If the `issue` checkbox is disabled** while creating the internal integration (Settings > Developer Settings > New Internal Integration), grant read permission on issues and events under Permissions, then check it. Webhook setup belongs after the command-line path works: the URL is `<tunnel>/webhooks/sentry`, the Client Secret goes in `.env` as `SENTRY_CLIENT_SECRET`, and `npm run dev` follows.